Claude can provide a short explanation with each support ticket classification that it makes. These explanations help a support team in two ways: the team can trust the automation, and it can adjust the automation when needed. Many traditional machine learning models offer little insight into their decision-making process, so a need for explanations is an indicator for using Claude in ticket routing.